Tom leads a warehouse shift and sends his manager a status note every Friday. When he asked Claude to save his approach, he wrote "keep it organized and professional," and he suspects that won't pin anything down.

For a Claude Skill, a saved approach that Claude loads when a task matches, two of the key moves are naming the format and setting the tone. Naming the format hands Claude the exact shape to fill in, for example "Three sections, wins, blockers, and priorities, each with at most three bullets". Setting the tone means saying who the output is for and how it should read, such as "direct and factual, written for a manager to skim".

Tom adds one real note he was happy with as the third move. Skills require Code execution and file creation and run on Free, Pro, Max, Ultra, Team and Enterprise plans.